Did the request half-finish? A developer closing down a wedding-venue inquiry responder got a 503 while asking Anthropic to remove its record of the company's Amazon S3 bucket, and is now drafting repair logic. None is needed. For customer-owned storage in Enterprise Frontier Safeguards (EFS, in beta on Claude Platform), a 503 on deleting a `draining` bucket's External Storage, Anthropic's record of the bucket, means that nothing changed. The response is to try the same Admin API call later. In Python:

```python
client = anthropic.Anthropic()

client.beta.organization.external_storage.delete(
    "estrg_01SDCCSbTxrXDpWc1phhtcfK"
)
```

Handle the 503 separately from the 400 with `external_storage_in_use` that the first delete of a `draining` bucket returns. That 400 calls for getting the External Storage and checking `status.removal_started`. Since a 503 leaves the delete unfinished, the bucket and Anthropic's access to it both stay in place.